Several Claude Code controls can touch the prompt cache lifetime of subagents, workflows, and background work, so it matters which one wins. `FORCE_PROMPT_CACHING_5M` overrides the environment variable dedicated to these requests. That variable in turn beats both `ENABLE_PROMPT_CACHING_1H` and the `subagentPromptCacheTtl` setting. Its name is `CLAUDE_CODE_SUBAGENT_PROMPT_CACHE_TTL`, it accepts `5m` or `1h`, and it is available in v2.1.242 or later.